Required variables and setup steps have a suggested home in a CLAUDE.md file for Claude Code: the Environment heading. Test commands and patterns go under Testing, quirks and common mistakes under Gotchas, and guidance on when to do what under Workflow. Each heading is meant to appear only if it is relevant to the project. The four belong to a list of eight recommended sections in claude-md-improver, a skill in the CLAUDE.md Management plugin of Anthropic's claude-plugins-official repository.